Reusing an existing Microsoft Entra app registration as the Claude API audience can leave an Azure workload with v1.0 tokens, which need different Workload Identity Federation settings from v2.0 tokens. A decoded sample token reveals the version in its `ver` claim, with `1.0` marking a v1.0 token. The cause is a property on the registration: Entra issues v1.0 tokens when `requestedAccessTokenVersion` is left unset, and v2.0 tokens when the registration has `api.requestedAccessTokenVersion: 2`.